The Tableau plugin in the Claude marketplace holds the "Verified" developer tier. The marketplace defines the tier in one sentence: "Verified plugins come from developers whose identity Anthropic has verified." In this case the developer is Tableau, which made the plugin. As defined, the label is a statement about the developer's identity, and Anthropic is the party that verified it.